Kenji runs release checks for a mobile banking website. Claude has finished examining his Playwright tests in a TestDino audit that he requested, and he asks what gets sent back to the service and by which route. According to the TestDino plugin's `testdino-audit` skill, a completed report has two parts: a score and a markdown report. With the current tools of the TestDino MCP server, Claude submits it through `submit_audit_report`. If the server exposes only the legacy `test_audit` tool, Claude calls that with this action:

```text
action: "analyze"
```

The legacy call must also carry `score` and `markdownReport`. Those two additions distinguish a submission from the earlier context fetch, which uses the same legacy action with no `score`. Submission is the fourth step of the skill's preferred flow, following the local review and the written findings.